Looking up Claude API parameters or caching rules should not require a developer to leave the tool they are working in, Warp argued about its own product. Warp said that when this knowledge is already present, "engineers stay in flow and ship faster." The knowledge comes from the Claude API skill, named claude-api, which is built into Warp.